**Q: I figured dropping Claude Sonnet 5.5 to medium effort would be basically free savings for our long-running coding agent. True?**

No. On long-horizon coding, the `effort` setting is a real tradeoff. In Anthropic's tests, Claude Sonnet 5.5 at `medium` scored about 7 points below its default, `high`, on the SWE-bench Pro subset, for about 59% of the cost per task (2 runs each). On an internal agentic-coding benchmark it scored 62.7% at `medium` and 77.8% at `high` (1 attempt per task).

You can turn the tradeoff back into a saving by running tasks at a lower effort and re-running only the failures at a higher one. That needs a failure signal such as tests, and each first-pass failure takes two runs' worth of time.